Marcus, an engineering lead, has connectors set up in his Claude account. He plans to have Claude refactor a service on the team's dev box, pulling information through one of those connectors along the way, and then close his laptop for the train ride home.

An SSH session in Claude Desktop suits the refactor, since it runs Claude Code on the dev box while Marcus works in Desktop on his own computer. Connectors from his Claude account are usable in that session, with one condition: they work while Desktop is connected to the remote machine. The task itself can keep running there after he closes the laptop, goes offline, or quits Desktop, but he shouldn't count on the connectors during that time. He has Claude do the connector-dependent steps first, or he leaves Desktop connected until they finish.